# Decision guide: raw HTTP and streaming with the Claude Messages API

**Should you call the API over raw HTTP?** Choose it when the project's language lacks an official Anthropic SDK, or when the job calls for direct HTTP requests such as cURL commands. Such a request targets `https://api.anthropic.com/v1/messages` and sends these headers:

```
Content-Type: application/json
x-api-key: $ANTHROPIC_API_KEY
anthropic-version: 2026-10-21
```

**Do you want one JSON response or a stream?** Both forms share that URL and those three headers. A basic body returns a JSON response. Including `"stream": true` returns Server-Sent Events (SSE), a sequence of named events with JSON data. A streaming body for `claude-opus-5-6` looks like this:

```json
{"model": "claude-opus-5-6", "max_tokens": 64000, "stream": true, "messages": [{"role": "user", "content": "Write a haiku"}]}
```

**Where will your code find the stop reason?** The location depends on the previous choice. In a single JSON response, `stop_reason` is a top-level field. A bash script that has saved the reply in `response` reads it with the JSON processor `jq`, and a tool-use loop, which returns tool results to Claude, checks this value:

```bash
stop_reason=$(echo "$response" | jq -r '.stop_reason')
```

With streaming, look in the `message_delta` event. It holds `stop_reason` under `delta` and the output token count under `usage`, and `message_stop` then ends the stream:

```
event: message_delta
data: {"type":"message_delta","delta":{"stop_reason":"end_turn"},"usage":{"output_tokens":12}}

event: message_stop
data: {"type":"message_stop"}
```